**Sorting exercise: where each piece of MCP tunnel data goes**

This exercise concerns a Claude Enterprise organization that runs an MCP tunnel and uses customer-managed encryption keys. The tunnel client is the component that opens the outbound connection to Anthropic, and a route maps a name to an MCP server behind the organization's proxy. Place each item before reading its answer.

**Part A: does the tunnel client send it to Anthropic on connecting?**

| Item | Answer |
| --- | --- |
| Tunnel ID | Yes |
| A route name the team picked, such as `docs` | Yes |
| Tunnel client version and proxy version | Yes, both |
| Chart version | Yes, when the deployment uses Helm |

**Part B: whose key encrypts it?**

| Item | Answer |
| --- | --- |
| A tunnel name added while the organization's key is active | The organization's key |
| A certificate authority (CA) certificate added while that key is active | The organization's key |
| The names of the tunnel's tokens | Anthropic's key |
| Certificate fingerprints | Anthropic's key |
| Connector URLs | Anthropic's key |
| MCP requests and responses | Set by the key coverage of the Claude product that sends them |

Two distinctions cause most wrong answers. A CA certificate and its fingerprint fall under different keys: the certificate can be under the customer-managed key while the fingerprint is under Anthropic's. Timing also matters, because the customer-managed key applies to tunnel names and CA certificates only when they are added during the period in which the key is active.